A genealogy app's agent has kicked off a slow search of parish records and shows as active, though it is doing nothing visible. The developer wants to give it a new tool right now.

Claude Managed Agents (beta, header `managed-agents-2026-04-01`) accepts an update to a session's agent configuration only when the session is `idle`. For a `running` session, the steps are to send a `user.interrupt` event by itself, wait until the status becomes `idle`, and then update.

Here the interrupt has a cost. A session with async tools, whose work the agent waits for, can stay `running` while the agent only waits. Interrupting it ends that awaited work, which in this case is the records search. If the results matter, the developer should let the search finish first. An open workflow run blocks the update with a 400 error even after an interrupt.